**Who must migrate Managed Agents sandboxes on GKE**

An automatic upgrade of a Google Kubernetes Engine (GKE) cluster can change the API underneath self-hosted Claude Managed Agents sandboxes. Two places decide whether you need to act: the cluster itself, and each install of the sandbox chart, `cma-sandboxes`. If even one of them is on the Agent Sandbox add-on's older API, a migration is due. That older API is `v1alpha1`, and the version that GKE replaces it with is `v1beta1`.